**I've written several careful paragraphs on what "high quality" means for my reports. Surely that's better for a Claude Skill than pasting in some old report?**

Paste the report. When you describe a skill for Claude to create, one real output that you were happy with tells Claude more about your quality bar than any description of that bar.

The example goes alongside two other things, the format the task needs and the tone it should have. It is useful again at testing time: after Claude builds the skill, ask for the task in a new conversation and put the result next to the example to compare structure and register.